A consulting firm publishes an internal leaderboard of which employees use Claude most. Since the developer moved it to the newer endpoints, the list includes entries that are not people, along with one line that has no owner at all.

The legacy Claude Enterprise `user_usage_report` and `user_cost_report` returned one row per user. In the Usage and Cost Analytics API (beta), the matching dimension is `actor`, the identity behind a request, and it covers more than human users. Grouping by it without a filter also returns rows for non-user identities and an `actor: null` row for unattributed usage.

To reproduce the per-user reports, the request needs both the grouping and the filter:

```
group_by[]=actor&actor_types[]=user_actor
```

The pair works on `GET /v1/organizations/analytics/usage` for tokens and on `GET /v1/organizations/analytics/cost` for spending.